Ken writes an event-handling class for his Linux bot with only the five callbacks he cares about, and he asks a colleague whether that is enough. It is not. The Zoom plugin's video-sdk/linux skill, in the anthropics/knowledge-work-plugins repository, warns that `IZoomVideoSDKDelegate`, the event interface of the Zoom Video SDK for Linux, has many pure virtual methods and that all of them must be implemented. The complete list runs to about 90 methods and is found in the header `zoom_video_sdk_delegate_interface.h`. Ken does not need real logic for events he ignores. The skill says to give unused callbacks an empty `{}` body:

```cpp
virtual void onUserManagerChanged(IZoomVideoSDKUser*) override {}
virtual void onVideoAlphaChannelStatusChanged(bool) override {}
```

He works through the header and adds a stub like these for every pure virtual method he has not already written.